**Q: I've been writing my hook's deny messages as "Denied." since I figured they only end up in front of me. Does the wording in Claude Code matter?**

It does, because of who reads it. In a Claude Code PreToolUse hook, a script that runs before a tool call, the `permissionDecisionReason` on an ask is shown to the person, but the reason on a deny is shown to Claude. Give both the reason and the route to approval so Claude can pass them on:

```json
{
  "hookSpecificOutput": {
    "hookEventName": "PreToolUse",
    "permissionDecision": "deny",
    "permissionDecisionReason": "Production needs an approved change ticket. Open a change ticket at https://change.example.com/new for version 4f2c9e1, wait for the release manager to approve it, then call release again with that ticket number."
  }
}
```

Write ask reasons for the human deciding whether to confirm.